Attributing Claude API requests to the end customer they were made for takes four steps: create, store, send and verify. Each customer is first registered with a user profile. Your code saves the identifier it gets back and includes it whenever it makes a request for that customer. Afterward, you confirm that the identifier is present on those requests. The identifier is an opaque `uprof_` ID, and the call that issues it is `POST /v1/user_profiles`.